### Stale values in the custom status bar

Out-of-date information in Claude Code's custom bar, such as a context percentage that lags behind the session, can be a symptom of how long the script takes. Claude Code cannot refresh the bar until the run finishes, so the display waits on the script. Avoiding stale output comes down to speed: the shell command set in `statusLine` needs to return quickly, because a slow status line script holds up the update for as long as it is running.